Midway through a language port, a senior developer sees the same translation mistake in file after file and is tempted to spend the weekend patching each one by hand. The Claude Code Migration Kit directs her elsewhere. All six of its steps follow one doctrine: "you don't fix the code — you fix the process that produced the code."

The kit sorts failures into two kinds. Individual failures get burned down by fixer agents. Recurring failures indict a rule, and the rule gets amended. Her mistake keeps recurring, so the thing to change is a rule, such as an entry in the rulebook that decides every translation question once. A failure that showed up in a single file would go to a fixer agent instead.